**One mod policy for Bedrock, Agent Platform, and Foundry users**

An organization whose Claude Code users run on Amazon Bedrock, Microsoft Foundry, or Google Cloud's Agent Platform can block user-installed mods (plugins that execute code in Claude Code) with identical behavior on each provider. The condition is the delivery method: the policy has to arrive as a managed settings file or by MDM. The setting to deliver is the built-in guard's `allowManagedModsOnly` option.